**Q: I attached a spreadsheet in an incognito chat and asked Claude to run a script on it and save a cleaned-up version. It wouldn't. Why not?**

Incognito chats have limited abilities in Claude Desktop on third-party platforms (3P). Claude can read the files that you attach, but it can't create or change files or artifacts, and it can't run code. Both parts of your request, running a script and saving a new file, fall outside what an incognito chat allows.

An incognito chat is one that stays out of your history and search, available in version 20.10192.0 or later when `incognitoChatsEnabled` is `true`. For file work, start a regular task in the Claude tab, where Claude can create and change files in folders you attach, subject to your organization's settings.